Kwame writes the onboarding script for new hires at his company. One step currently says "open Claude Code, then type this into the chat to get our formatter," and he would like the script to do that without anyone opening a session.

The shell command `claude plugin install` fits, because it installs a Claude Code plugin without starting a session, which suits a setup script. It uses user scope by default, enabling the plugin for that person in every project on the machine. Passing `--scope project` (everyone in the repository) or `--scope local` (you, this repository only) changes that.

For the team's formatter, Kwame adds:

```bash
claude plugin install formatter@your-org --scope project
```

Here `formatter` is the plugin and `your-org` is the marketplace it comes from. In a terminal, the command prints `Installed plugin: formatter@your-org (scope: project)` when it finishes.